Suppose a bug report in a triage job includes a short looping animation, and the error appears only near the end of it. Sent to the Claude API as image input, that part goes unused, because the API takes the opening frame alone. A developer who exports that opening frame as a PNG and sends it instead has the same number of input tokens counted. This first-frame rule is how the Claude API handles an animated GIF.